**Q: How do I attach a description to a single parameter of a tool in the MCP Python SDK?**

Wrap the parameter's type in `Annotated` and add a `Field`, from the Pydantic library, with a description:

```python
from typing import Annotated
from pydantic import Field

@mcp.tool()
async def find_available_rooms(
    day: date,
    hour: Annotated[
        int, Field(description="Start hour on a 24-hour clock (2 p.m. is 14).")
    ],
    people: int = 1,
) -> dict[str, Any]:
    ...
```

The type of `hour` is still `int`. What changes is the tool definition that Claude reads, where the description now sits next to the type:

```json
"hour": {
  "description": "Start hour on a 24-hour clock (2 p.m. is 14).",
  "type": "integer"
}
```

The other inputs, `day` and `people`, can be described in the same way.